# Reference: the StockPilot weekly inventory report template

The `weekly-report` skill, part of the StockPilot workshop materials in Anthropic's anthropics/cwc-workshops repository, fixes the layout of an inventory agent's weekly report with this markdown template:

```markdown
# Inventory Report — {{warehouse or "All Warehouses"}} — week of {{date}}

## Stockouts (on_hand = 0)
| SKU | Product | Warehouse | Days out |
...

## Low Stock (below reorder point)
| SKU | On hand | Reorder pt | Days cover | Action |
...top 15 by urgency (lowest days_cover first)...

## Open POs
| PO | SKU | Qty | Supplier | ETA |
...from /mnt/user/sinks/purchase_orders.jsonl...

## Forecast Risk
SKUs where promo_next_month=1 or is_seasonal=1 and on_hand < 14d cover.
One line each: SKU, reason, recommended action.
```

**Title.** The first line names the warehouse, or says "All Warehouses", and gives the week's date. Four headings follow in a set order.

**Stockouts.** Items with nothing on hand appear in a four-column table: SKU, Product, Warehouse and Days out.

**Low Stock.** SKUs below their reorder point appear under five columns: SKU, On hand, Reorder pt, Days cover and Action. The table stops at the 15 most urgent, and the lowest `days_cover` (on-hand stock divided by average daily sales) comes first.

**Open POs.** Open purchase orders are shown by PO, SKU, Qty, Supplier and ETA.

**Forecast Risk.** The last heading holds one line per item instead of a table. It covers SKUs where `promo_next_month=1` or `is_seasonal=1` and on-hand stock is under 14 days of cover, and each line gives the SKU, the reason and the recommended action. Its inputs are the flags in `/mnt/user/data/products.csv` and the computed days of cover.